The beta namespace for Message Batches in the Claude Ruby SDK is `client.beta.messages.batches`. Use it in place of `client.messages.batches` whenever a batch relies on beta features. The call also takes `betas:`, which is written beside `requests:` as a sibling argument. In this example, `betas` and `requests` are variables that the application has already prepared:

```ruby
batch = client.beta.messages.batches.create(
  requests: requests,
  betas: betas
)
```